At a language-learning startup, Kenji administers the organization in the Claude Console. API usage rose last month, and he cannot tell whether it came from an engineer testing lesson prompts or from the automated job that grades quizzes.

Personal keys and service account keys in the Claude Console address this question. Each one acts as a specific account: a personal key acts as the user who created it, and a service account key acts as a service account. Because every such key belongs to one account, admins can track usage per account, according to Anthropic's changelog.

Kenji asks each engineer to create a personal key for their own work, and he puts the grading job on a service account key. From then on, he can track each engineer's usage separately from the grading job's usage.